**Custom roles and artifacts on Enterprise plans**

Custom roles on Claude Enterprise plans let admins turn an artifacts feature on for specific groups instead of the whole organization. The organization setting acts as the main switch, and custom roles are the per-user switches underneath it. If a feature is off at the organization level, no custom role can grant access to it.